**Q: I assume slides from an AI tool like Brightdeck come out as pictures that I can't edit once I download them. Is that the case?**

According to Brightdeck's listing in the Claude marketplace, it isn't. The listing describes the export as "fully editable shapes and text, not flat images," meaning that slide elements stay as objects you can change instead of being flattened into a picture. Brightdeck offers two formats for exporting and downloading a presentation made in Claude: PowerPoint (.pptx) and PDF.